More than 700 actions for GoHighLevel, covering contacts, conversations, calendars, deals, workflows, invoices, emails, social posts and more: that is the figure given for the full set of MakeBox tools for GoHighLevel. The claim appears in the Claude plugin marketplace listing for AI Agents for GoHighLevel, which says users of the plugin get all of these tools and not only the ones for AI agents.